**Pull request watching in Claude Tag**

Pull request watching is a Claude Tag capability for following a pull request that already exists. Claude subscribes to that pull request and posts in Slack when its CI status changes. It works for a pull request that Claude opened and equally for one that a person opened. With Claude watching, you do not have to keep refreshing the pull request's page to learn how CI turned out.